Claude Tag results that need fixing call for different responses depending on the cause. If the work is incomplete, the user asks which sources or channels Claude searched, because it may have been blocked from some of the sources the user wanted or may have stopped the task early. If the request was not clear, the user replies and rewrites it, including what is wanted, the form, what to prioritize, and where to look.